Trussi AI, the Claude marketplace plugin for the Trussi roofing CRM, makes three security claims in its listing. Sign-in uses OAuth 2.0, an authorization standard, with PKCE (Proof Key for Code Exchange), and Claude only sees data the user's account already allows. Every request is account-scoped and capability-checked, "exactly like the Trussi app." Read and write are separate scopes, meaning separate grants of access, which the user approves when connecting.